**Q: If I tell the claude-for-legal PIA skill I want to post the assessment to a company-wide list, it'll just stamp a privileged header on it and help me paste it, right?**

No, the skill specifically rules that out. The `pia-generation` skill in the privacy-legal plugin (anthropics/claude-for-legal) treats a company-wide list as a destination that waives privilege protection. When a destination for a Privacy Impact Assessment (PIA) looks outside the privilege circle, the skill tells Claude to flag it and offer three options: (a) the privileged version for legal only, (b) a sanitized version for the broader channel, or (c) both. Its instruction is not to "silently apply a privileged header and then help paste it somewhere the header won't protect it."